**Decision guide: Claude Code CLI or the Claude Desktop Code tab?**

The terminal CLI and the Code tab in the Claude Desktop app run the same underlying engine, so the choice depends on what the job requires.

*Does a script or pipeline need to call Claude Code?* Choose the CLI. Automation through `--print` or the Agent SDK isn't available in Desktop.

*Does the work repeat on a schedule?* Either fits. Desktop has scheduled tasks, and CLI users rely on cron jobs or CI pipelines.

*Will several sessions run in parallel?* Either fits here as well. The CLI uses a separate terminal for each session and isolates one with the `--worktree` flag. Desktop shows sessions as sidebar tabs and can run a session in its own worktree.

*Should Claude lead a coordinated team?* Agent teams, in which Claude acts as team lead and hands teammates tasks from a shared task list, exist in the CLI and not in Desktop. If the goal is multi-agent work within one session, Desktop runs dynamic workflows. Claude in Desktop can also message and manage the user's other sessions directly.

*Is the experimental Code Mode needed?* Run the CLI in a terminal. Desktop sessions start without Code Mode even when the setting is on.

*Must requests go through a cloud provider?* The CLI supports Amazon Bedrock, Google Cloud's Agent Platform, and Microsoft Foundry. Desktop connects to Anthropic's API by default, though it can be routed through a gateway. Claude Desktop on 3P runs the Code tab on any of those three providers or on a self-hosted LLM gateway.